**Migration checklist for `code_execution_20250522`**

*Legacy code execution tool, Claude API. Steps to get off it? Short version, please.*

There are two steps. First, replace the tool type in your API requests:

```diff
- "type": "code_execution_20250522"
+ "type": "code_execution_20250825"
```

Second, if your application parses responses programmatically, review that handling. The API stops sending the earlier blocks for Python execution and sends new response types for Bash and file operations instead: `bash_code_execution_result` and `text_editor_code_execution_*_result` replace `code_execution_result`.

The legacy beta header, `code-execution-2025-05-22`, isn't required by the current versions. Once you're on `code_execution_20250825`, reaching `code_execution_20260120` or the latest `code_execution_20260521` takes only another change to the `type` string, because all three current versions return the same response blocks.